**The shared-channel case that goes straight to your Claude admin**

When Claude won't respond in a shared Slack channel, the usual remedy is to relocate to a DM or to an internal channel in one workspace. One situation calls for something else: the person who manages your organization's Claude account at claude.ai should look into what caused it. You can identify it by a Claude Tag notice that nobody else sees and that opens with the words "Claude can't work with you in this conversation: it couldn't confirm". Claude Tag is the app that handles `@Claude` mentions in Slack.